A bakery owner wants better videos for his brand but has little time to spare, and he assumes AI editing help is meant for professionals. Descript's team sees the most meaningful impact of Underlord, its Claude-powered editing agent, elsewhere: in expanding who can make videos in the first place, more than in efficiency gains for power users. Rachel Bloch Mellon, Descript's Head of AI Engineering, said Underlord "might make a pro user who produces five videos a week much more efficient." She called it "an even bigger unlock" for the teacher who wants engaging content for students but lacks the time to learn complex NLE (non-linear editing) software, and for "the time-constrained small business owner who wants to elevate their brand messaging."